**I assumed the Human Resources plugin in Claude Cowork was just a recruiting tool. Is it any use to those of us who don't hire?**

Recruiting is only one of the areas it covers. The Human Resources plugin for Claude Cowork is meant to streamline people operations more broadly: recruiting, onboarding, performance reviews, compensation analysis, and policy guidance. If your week is spent getting new starters settled, running review cycles, examining pay, or answering policy questions, those tasks all fall within its stated scope. It also ships with org-health skills such as `/org-planning`, which serves as a starting point for analyzing engagement survey responses.